**Q: I've been looking at the Adobe for Creativity plugin for Claude, and I assumed it handles one file and one edit at a time. Is that right?**

No. The Claude marketplace listing for Adobe for Creativity names three abilities that go beyond a single edit: editing multiple assets at once, adapting them for different platforms, and completing multi-step creative workflows. The listing's own sentence reads: "Edit multiple assets at once, adapt for different platforms, and complete multi-step creative workflows for polished results."

Some of the suggested prompts match these claims. One asks for a batch edit of several photos, and another asks for variations of a post for Instagram, LinkedIn, and TikTok. The plugin draws on Adobe Creative Cloud tools for images, vectors, design, and video.